**Moving a Claude charge to another day of the month**

To be charged on a different day for a Claude Pro, Max, or Ultra plan bought on the web, cancel the plan and sign up again on the day you want, since the monthly cycle then runs from that date. Before the old plan runs out, spend any remaining limit resets, as there is no guarantee they will be there on return. This route is needed because there is no direct way to edit the subscription billing date.